Claude Tag can be allowed to do more on its own in a team's channels once its results on a kind of task are reliably good. The added independence takes three forms: replying without being tagged, repeating tasks on a schedule, and looking after something ongoing. These steps follow from the habit of extending trust in Claude Tag gradually, with ways to check the work in place.